Someone who looks after the skills, plugins, and connectors shared across a Claude Enterprise organization needs to add, edit, and remove them. A custom role can grant exactly that, with directory management included. A read-only alternative lets a member see organization plugins and skills, connectors, marketplaces, and publish requests without changing anything. On the role's Permissions tab, both levels belong to the Libraries area: "Can manage" for the first case and "Can view" for the second.